Forty credits buys a 4-second clip, 65 credits an 8-second clip and 95 credits a 12-second clip from Sora 2 Image-to-Video, the QuickDesign model with the slug `sora2-i2v`. These amounts come from a lookup by duration; the model is not charged per second. Measured per second, the QuickDesign skill in the anthropics/claude-plugins-community repository says, Sora 2 costs less than Seedance 2.0 R2V (reference-to-video) at 1080p.